The On-Call Kit's deploy-rollout reference does not accept a successful retry as a fix. When "retry the deploy" fixed the problem and nothing else changed, the reference says the cause is usually a race or a dependency blip, and that it will be back. The incident should be logged as unresolved in `lessons.md`, the file whose entries later graduate into triage references, with the retry noted. In the reference's words, "a retry that works is evidence, not resolution".